The tool runner of the Anthropic TypeScript SDK, `client.beta.messages.toolRunner()`, is a beta method for the Messages API of Claude. It passes the inputs generated by the model into the right tool and hands the result back to the model. Tool inputs are described with Zod schemas or JSON Schemas. In the example, `weatherTool` is a tool defined earlier with the SDK's tool helpers, and awaiting the runner yields the final message.

```typescript
const client = new Anthropic();

const finalMessage = await client.beta.messages.toolRunner({
  model: "claude-opus-5-6",
  max_tokens: 1000,
  messages: [{ role: "user", content: "What is the weather in San Francisco?" }],
  tools: [weatherTool]
});
console.log(finalMessage.content);
```